**Q: For my dashboard I'd like to nest each worker thread under its workflow phase, keyed by `agent_name`. Which field gives me the phase?**

None does. In Claude Managed Agents (beta), no event or field says which phase a workflow run's thread works in. A run is one execution of a multi-agent program, and phases are the stages that program declares.

The key has a problem too: several threads of one run can have the same `agent_name`, so it can't identify a thread. Use `session_thread_id` to tell threads apart. For progress, follow the run's phase events, `workflow_run.phase_started` and `workflow_run.phase_ended`. A layout that fits the available data shows phase progress for the run, with a separate list of its threads keyed by `session_thread_id`.